Over the next year, a graduate student in education expects to send several rounds of improvements to Anthropic's k12-teacher-skills repository. She has two questions: do the terms she accepts today reach work she has not yet written, and what does Anthropic promise on its side?

The project's Individual Contributor License Agreement (CLA), version 2.2, answers both. A signer accepts its terms for Contributions "present and future" that they submit to Anthropic, so her later rounds fall under the same agreement as her first. In return, Anthropic shall not use her Contributions in a way that is contrary to the public benefit or inconsistent with its bylaws. The timing of that second limit is specific: the bylaws that count are those in effect at the time of the Contribution.